**Q: If I run `/sandbox` in Claude Code, does that switch sandboxing on for my whole machine? And where does my choice get stored?**

It applies to one project only. The `/sandbox` command turns Bash sandboxing on for the current project, which means the folder you started Claude Code in, or the git repository that contains that folder. Claude Code saves the sandbox mode you pick, regular permissions or auto-allow, in this file in the project:

```
.claude/settings.local.json
```

To turn sandboxing on across projects instead, set `sandbox.enabled` to `true` in `~/.claude/settings.json`. Either way, Bash sandboxing limits where Claude's shell commands can write and which websites and servers they can connect to.